`phone:read:admin` covers reading devices and provisioning data in Zoom Phone, according to the Classic OAuth Scopes reference in the partner-built Zoom plugin in Anthropic's knowledge-work-plugins repository. APIs under this classic OAuth permission include List devices, Get device details, List Smartphones, List updatable firmwares and List activation codes. It also covers provision templates, firmware update rules, common areas and their settings, and Zoom Rooms, both under a Zoom Phone license and without Zoom Phone assignment.